Metal's Claude marketplace listing names five workflow tools: `list_workflows`, `get_workflow`, `list_workflow_runs`, `get_workflow_run` and `run_workflow`. Two of the names refer to workflow runs and three to workflows themselves. In Metal's own description, the workflows that it runs are approved workflows, and they are run while respecting each user's Metal permissions.